A warehouse logistics team wants an Anthropic-hosted agent that reconciles shipment spreadsheets. Nobody on the team has set one up before, and they would also like the settings reviewed without anything being altered.

Two subcommands of the `claude-api` skill cover these needs for Claude Managed Agents, the beta surface for server-managed stateful agents. The skill is an Agent Skill that gives Claude current API reference material. To set up the new agent, the developer runs an interview-driven walkthrough:

```text
/claude-api managed-agents-onboard
```

For the review, a second subcommand compares an agent's settings against the "Secure your Managed Agents deployment" guide:

```text
/claude-api managed-agents-secure
```

That check is read-only, so the agent's settings stay as they are. The `managed-agents-secure` subcommand is available in the skill bundled with Claude Code, which makes Claude Code the place to run the review.